**Is there some prompt-builder helper in the Claude Python SDK that Anthropic's support chatbot sample uses to merge its prompt pieces?**

The sample doesn't use one. Anthropic's Acme Insurance chatbot relies on Python's built-in `str.join`, called on a string containing one space, so the pieces are concatenated with a single space between them:

```python
TASK_SPECIFIC_INSTRUCTIONS = " ".join(
    [
        STATIC_GREETINGS_AND_GENERAL,
        STATIC_CAR_INSURANCE,
        STATIC_ELECTRIC_CAR_INSURANCE,
        EXAMPLES,
        ADDITIONAL_GUARDRAILS,
    ]
)
```

Each name in the list is an ordinary string constant defined earlier in `config.py`: general company information, car insurance details, electric car insurance details, the sample conversations, and the written dos and don'ts. The result, `TASK_SPECIFIC_INSTRUCTIONS`, is one string that serves as the task prompt. Writing the parts separately makes each one quicker to adjust while debugging.